Compatibility with one program doesn't imply coverage by another benefit. The Cyber Verification Program works together with Enterprise Frontier Safeguards (EFS, beta), yet its requests get no data retention exemption through a vendor. That exemption goes to a company approved by Anthropic from a software vendor's link, for internal use, when the vendor has Legacy zero data retention (Legacy ZDR) and has completed its steps with Anthropic. It places the Claude models that require data retention under the vendor's Legacy ZDR, and those models are called Covered Models.